**Pre-release checklist: an agent harness that reconfigures itself around compaction**

This list is for a Claude API agent that adds tools or switches effort while running and uses compaction, which replaces a long context with a summary once the prompt passes a token trigger. Cost and acceptance need separate checks.

1. **Are cache-breaking changes kept out of the middle of the session?** In Anthropic's August 24, 2026 triage-agent test on Claude Sonnet 5 with the 5-minute prompt cache, sessions that began at low effort, then moved to default effort and added one tool, cost $0.95 with those changes mid-session and $0.75 with both on the first request after the first compaction. Default effort with no changes cost $0.81.

2. **Are they kept off the request that triggers compaction?** On August 25, 2026, the same changes on that request made Claude Sonnet 5's summarization pass write 81,000 tokens to the cache instead of reading them: $0.21 rather than $0.04 for the pass, and $0.92 per session.

3. **Does the post-compaction request return a thinking block?** A November 9, 2026 test on Claude Opus 5.5 and Claude Fable 5.2 used adaptive thinking, no caching, a 50,000-token trigger, and `prefix_mismatch_behavior` set to `"error"`. The compaction reply held a compaction block, then a thinking block. Sent back with one new user turn, it succeeded; with a tool added to `tools` or the system prompt reworded, it got a 400 error. The cheapest moment in item 1 can therefore still be rejected under these settings.

4. **Does the harness edit history without compaction?** In that November test, adding a tool, rewording the system prompt, or removing a text block from an earlier user turn each got the 400 error in an uncompacted conversation too.